A team lead with no programming background is about to set up a plugin in Cowork. He fears being shown file paths and odd symbols he can't interpret.

The cowork-plugin-customizer skill in Anthropic's knowledge-work-plugins repository rules that out. It requires all user-facing output, meaning todo list items, questions and summaries, to be written in plain, nontechnical language. Plugin templates contain `~~`-prefixed placeholders that get replaced with real values, but Claude is told never to mention `~~` prefixes, placeholders or customization points to the user. Everything is to be framed in terms of the plugin's capabilities and the organization's tools.

The skill illustrates the difference with two todo items:

- **Good:** "Learn how standup prep works at Company"
- **Bad:** "Replace placeholders in skills/standup-prep/SKILL.md"

The good version describes the plugin's purpose, while the bad one exposes a file path and the template mechanics.